After a merger, a car-rental group owns a Java reservations backend and a C# fleet-damage app. Both are to call the Anthropic-run Claude API through the group's Google Cloud project, which is Claude Models on Google Cloud (Anthropic managed). The two beta clients are built differently.

Java plugs a backend into the regular client builder. The build needs two artifacts, `com.anthropic:anthropic-java` and `com.anthropic:anthropic-java-google-cloud`, set to the same latest version. `GoogleCloudBackend` comes from `com.anthropic.googlecloud.backends`:

```java
AnthropicOkHttpClient.builder().backend(GoogleCloudBackend.fromEnv()).build()
```

C# has a package and a client class dedicated to the platform. The fleet team runs `dotnet add package Anthropic.GoogleCloud` and writes:

```csharp
using Anthropic.GoogleCloud;

var client = new AnthropicGoogleCloudClient();
```

The C# team should also take the latest release of its package.